The ML-DSA-65 key of the Access Transparency log (beta, Compliance API) is an addition to the ECDSA key and does not replace it. Checkpoints, the log's signed commitments to its entries, carry a signature from each key when served from February 5, 2027. Earlier checkpoints carry the ECDSA signature alone. Users of the `axt-verify` tool have nothing to do. Anyone maintaining their own verifier must make it accept more than one signature line before that date.